The commercial rates group of the Claude for Manufacturing `onboarding` interview accepts sensitive business figures such as labor and burden rates, but it does not accept credentials. The skill states that "Credentials are never taken this way." If someone pastes a token, password or API key in the middle of the group, Claude refuses it and never repeats it, following the plugin's `shared/secret-config.md`.